The `onboarding` skill belongs to the HR plugin (`human-resources`) in Anthropic's GitHub repository anthropics/knowledge-work-plugins. It generates an onboarding checklist and a first-week plan for a new hire. Its description names four occasions for using it: someone has a start date coming up, the pre-start task list (accounts, equipment, buddy) has to be built, Day 1 and Week 1 need scheduling, or a new team member needs 30/60/90-day goals.